Hannah, a product manager on a Claude Team plan, gets a notification that someone she has never met was invited to her roadmap artifact. She never sent that invitation. It came from an outside consultant to whom she had given Editor access.

This is how email invitations (beta) work for Claude artifacts. The artifact's owner can invite people. On Team and Enterprise plans, anyone who can edit the artifact can invite people too, and that includes editors who were themselves invited from outside the organization.

The notification is the built-in notice to the owner: Hannah hears about it whenever someone else invites a person or changes an invited person's access. If the new invitation is unwanted, she can remove that person in the artifact's Share menu.